Nothing taken from an I-9 form may appear in an output of Anthropic's small-business plugin, and neither may an image or a number from a government ID or a passport. The prohibition holds for every kind of output, including chat, spreadsheets, CRM notes and log lines. It is one of the never-reproduced entries in `small-business/shared/personal-data.md`, the plugin's shared personal-data file in the anthropics/knowledge-work-plugins repository.